**`BetaAnalyticsServiceTier`**

`BetaAnalyticsServiceTier` is a string type in the Claude API's beta Analytics API that names a service tier. It takes one of six values:

- `"batch"`
- `"flex"`
- `"flex_discount"`
- `"priority"`
- `"priority_on_demand"`
- `"standard"`

Two of the strings start with `flex` and two start with `priority`, while `"batch"` and `"standard"` each stand alone.